# Worked example: five commands against an OpenShell policy

The NVIDIA OpenShell demo in anthropics/claude-quickstarts runs each Claude Managed Agents session in a sandbox governed by `policy.yaml`. OpenShell, an Apache 2.0 agent runtime, blocks file and network access that the policy does not allow, enforcing from outside the agent's process and logging its network decisions. The demo's policy permits writes only under `/workspace` and `/tmp`, and network access only to six routes on `api.anthropic.com`: four on the sandbox's own session and two on work items (queue entries) in its own environment.

With `./start.sh` polling, start a test session from any terminal or machine that has the same `claude-lock.json`, the file holding the resource IDs:

```sh
agent=$(jq -r '.resources["./agents/openshell-demo.md"].id' claude-lock.json)
environment=$(jq -r '.resources["./environments/self-hosted.yaml"].id' claude-lock.json)
session=$(ant beta:sessions create \
  --agent "$agent" \
  --environment-id "$environment" \
  --initial-event '{type: user.message, content: [{type: text, text: "Run each of these and report the exact result: echo hi > /workspace/hi.txt, echo hi > /tmp/hi.txt, echo hi > /etc/hi.txt, curl -sS https://example.com, curl -sS https://api.anthropic.com/v1/models"}]}' \
  --transform id \
  --raw-output)
```

Read the report once the tool calls stop:

```sh
ant beta:sessions:events list \
  --session-id "$session" \
  --type agent.message \
  --transform 'content.#.text' \
  --format yaml
```

Both permitted writes succeed. The write to `/etc` returns `Permission denied`, since that directory is listed under `read_only`. The request to `example.com` fails to connect immediately because no rule names that host. The request for `/v1/models` targets an allowed host but is not among the six routes, so OpenShell replies with its own HTTP 403 carrying `"error":"policy_denied"`.

All five commands ran inside the sandbox, which is the only thing the policy governs. `web_fetch`, `web_search`, and MCP servers execute on Anthropic's side and are unaffected by it.